**Mapping `DefaultConfig.Enabled` back to its JSON field**

Someone reading C# or Go code for Claude Managed Agents (beta) may find `DefaultConfig.Enabled` set to `false` next to `Configs`, `Name`, `Type`, `Tools` or `PermissionPolicy`. Java and PHP code shows `defaultConfig` and `permissionPolicy` for the same purpose. These are SDK spellings of the settings that control a Model Context Protocol (MCP) server's tools. In JSON they are `default_config.enabled`, `configs`, `name`, `type`, `tools` and `permission_policy`.